Two people at a furniture manufacturer want to run a supplier-quote agent on infrastructure that their own team operates. Priya leads the project and has never used that deployment option. Her colleague Tomas belongs to a second Claude Console organization that was approved months ago, but he is currently working in a different organization and sees only a note about requesting access.

What they are after is self-hosted Claude Managed Agents, and each of them has a different route to it. Priya requests access by contacting her company's Anthropic account team. Tomas has nothing to request, since he is a member of an organization that already has access. He signs in to the Claude Console at https://platform.claude.com, switches to the organization that has access, and reloads the page he was reading.